During a test call, a QA tester sees a Windows app with built-in Zoom meetings fail and log a code she doesn't recognize. She wants to know what it means before filing a bug.

The lookup she needs is the Common Issues guide, stored at `troubleshooting/common-issues.md` in the zoom-meeting-sdk-windows skill. That skill belongs to the partner-built Zoom plugin in Anthropic's knowledge-work-plugins repository and covers the Zoom Windows Meeting SDK, Zoom's native C++ kit for Windows desktop apps. The skill points the question "What error code means what?" to this guide, whose error code tables cover six categories: SDKERR, AUTHRET, Login, BO, Phone and OBF. She finds the category her code belongs to and reads its meaning there. The tables reflect v6.7.2.26830, and the skill warns that other SDK versions may use different error codes.